Tax season doubles the traffic to a receipt-labeling app, and its developer, a Claude Max subscriber, wonders whether moving to a bigger plan would help now or only at renewal. His app calls the Claude API using the $100 USD monthly credit that Max includes.

An upgrade from Claude Max to Claude Ultra delivers prorated API credits right away, followed by $200 USD each billing cycle. One exception depends on where the subscription is bought: for someone who subscribes through Google Play, the $200 USD credit arrives later, by the next renewal at the latest. He checks how he pays before counting on the timing. After upgrading, he can confirm the amount and expiry date in the **Promotional credits** section of the Claude Console's Billing page (`platform.claude.com/spending/billing`).